A ticketing site for local theaters launches on Friday, and its developer plans to open Claude-account login to everyone on Thursday night. That schedule is risky. Publishing an OAuth app for Sign in with Claude, a beta service, can require proof that you control the app's domain, which is the domain of its homepage. The proof is a DNS record, and a DNS change can need up to 48 hours to take effect.

He can get ahead of the delay. The checklist on the app's page in the Claude Console has a **Prove your domain** step that sets the homepage and hands out the record early. He adds that TXT record where he manages the domain's DNS. In the publishing dialog box, if **Prove your domain** appears, he clicks **Check** and, once the domain reads **Proven**, clicks **Continue**.